**Q: No playbook configured. Which carveouts does triage-nda require by default?**

Four of them. Carveouts are the exceptions to an NDA's confidentiality obligations, and the triage-nda skill in the Legal plugin of Anthropic's anthropics/knowledge-work-plugins repository lists them among the defaults it applies when no NDA playbook is set up. The required ones cover information that is independently developed, information that is publicly available, information rightfully received from a third party, and information whose disclosure is required by law. The skill tells Claude to note clearly that defaults are in use. An organization that wants its own list can define required carveouts in a playbook kept in local settings such as `legal.local.md`.